**Q: I'm new to product work and trying to picture this concretely. How does user feedback turn into something buildable in Rakuten's agent workflow?**

Yusuke Kaji, Rakuten's General Manager of AI for Business, described the flow in one Rakuten product during a Q&A with Anthropic about Claude Managed Agents. An agent chatted with users to learn their needs and pain points, then created tickets. Triage came next, done either by another agent or by human colleagues. When Rakuten decided to take a ticket on, the team worked with agents to finalize the PRD, wireframe or prototype. Kaji said they ran that iteration quickly and kept going until their success criteria were met.